**Troubleshooting `file:` in Claude Files API uploads (Anthropic PHP SDK)**

These entries cover `$client->files->upload()`, whose `file:` argument accepts exactly two kinds of value: an `Anthropic\Core\FileParam` object or a string.

*Symptom: the upload throws a `TypeError`.* Look for a call like this one:

```php
$client->files->upload(file: fopen('upload_me.txt', 'r'));
```

The handle that `fopen()` returns is neither a `FileParam` nor a string, so PHP rejects it. Wrap the handle:

```php
use Anthropic\Core\FileParam;

$file = $client->files->upload(
    file: FileParam::fromResource(fopen('upload_me.txt', 'r'), contentType: 'text/plain'),
);
```

*Symptom: the uploaded file contains only a filename.* The cause is a path handed over as a bare string:

```php
$client->files->upload(file: 'upload_me.txt');
```

A string is a permitted type, but the SDK sends it as the body of the file. Nothing is opened on disk, and the stored file holds the characters `upload_me.txt`. The `fromResource()` version above fixes this case too.

*Question: the data is in a variable and was never written to disk.* Build the parameter from the string itself:

```php
$file = $client->files->upload(
    file: FileParam::fromString($content, 'name.txt', contentType: 'text/plain'),
);
```

`FileParam::fromString()` takes the contents first, then the filename, then the named `contentType` argument. All of these calls go through `$client->files` with no beta header, which needs PHP SDK 0.43.0 or later.